`workflows.enabled` set to `false` turns off dynamic workflows (beta) on a self-hosted Claude Managed Agents server. Add it to the YAML settings file, not to `.env`, and apply the change:

```yaml
workflows:
  enabled: false
```

The setting leaves open workflow runs alone. They continue until they finish or until you end each one.